Typing an approval into the chat sets nothing in the commerce-agents merchant agent (GitHub repository anthropics/commerce-agents). By default, a staged change reaches the platform only if its id appears in `MerchantSessionState.approved_change_ids`, and host code is the only thing that writes to it. For any other id, `apply_change` does not succeed. The setting behind this behavior is `require_host_approval`, whose default value is `True`.